For a client's annual review, a wealth advisory consultant named Sofia needs three dense deliverables: a slide deck, a PDF report and a detailed spreadsheet dashboard. She wonders which of them her Python script should break into smaller pieces.

Claude's PowerPoint, PDF and Excel Skills, called through the beta Skills API, cover the three formats, and they call for different handling. The Claude Cookbook notebook "Claude Skills for financial applications" (October 15, 2025), which runs on `claude-sonnet-5-5`, reports from its authors' testing that PowerPoint and PDF generation is very reliable for complex content. For complex Excel dashboards it advises several focused workbooks instead of one complex file, with names such as `financial_pnl.xlsx` and `kpi_dashboard.xlsx`.

Sofia therefore puts the complex material for the deck and the PDF into their prompts as planned, and she splits only the spreadsheet dashboard into separate focused workbooks.